Prompt caching, the Claude Platform feature that resumes from a stored prompt prefix, serves several interactive workloads. Conversational agents get lower cost and latency in extended conversations, especially those with long instructions or uploaded documents. Coding assistants improve auto-complete and code base Q&A by keeping relevant sections or a summarized version of the code base in the prompt. Agentic tool use benefits as well, since multiple tool calls and iterative code changes typically require a new API call for each step.